A youth soccer league sends parents a written recap of every weekend match, and the email is scheduled for 7 a.m. on Tuesday. In testing, the developer submitted all the match stats to Claude as one background job and had recaps back in well under an hour, so she set the production job for 6 a.m. that same morning.

That schedule is too tight for the Message Batches API, the Claude Platform endpoint (`POST /v1/messages/batches`) that handles Messages API requests asynchronously at 50% of standard prices. Most batches complete within 1 hour, but "most" is not a promise, and the maximum is 24 hours.

Planning against the maximum means submitting before 7 a.m. on Monday. The send step should also confirm completion instead of trusting the clock: in TypeScript, it calls `client.messages.batches.retrieve` with the batch's `id` and proceeds once `processing_status` is `"ended"`.